**Spell out the side effect in the tool's description**

Name the change a custom tool makes, because in Claude Managed Agents (beta) the server depends on the name and description when it evaluates calls to that tool. This Python definition states its effect and requires the strings `ticket_id` and `note`:

```python
ticket_tool = {
    "type": "custom",
    "name": "add_ticket_note",
    "description": "Add an internal note to one support ticket and return the note ID.",
    "input_schema": {
        "type": "object",
        "properties": {
            "ticket_id": {"type": "string", "description": "The ticket ID"},
            "note": {"type": "string", "description": "The text of the note"},
        },
        "required": ["ticket_id", "note"],
    },
    "permission_policy": {"type": "auto"},
}

agent = client.beta.agents.create(
    name="Support Agent", model="claude-opus-5-6", tools=[ticket_tool]
)
```

Your application must still check each call's outcome before running it. The advice applies under the `auto` policy.